**Roster version pinning in Claude Managed Agents**

The `multiagent` roster of a Claude Managed Agents coordinator, the list of child agents it can delegate to, does more than name the children. It pins each one to the version that is current at the moment the coordinator is created. Although the roster is written as plain agent ids, it therefore refers to particular versions, which matters when a child is updated afterward. In Python, under the `managed-agents-2026-04-01` beta header, the pin is taken when `client.beta.agents.create` runs with this argument:

```python
multiagent={
    "type": "coordinator",
    "agents": [standards_researcher.id, lesson_writer.id],
}
```